Fitting a plugin to one organization involves four kinds of edits. Workspace IDs, project names and team identifiers are set as configuration values. A generic link like `tickets.example.com/your-team/123` is rewritten to the real tool's pattern, for instance `app.asana.com/0/PROJECT_ID/TASK_ID`. Instructions, skills, workflows and references are revised as content updates. In generic setup, where the plugin is still a template with `~~`-prefixed placeholders, those placeholders are swapped for real values, so `~~Jira` becomes `Asana`. This four-part list comes from Phase 3 of cowork-plugin-customizer, a skill in Anthropic's knowledge-work-plugins repository.